When awaited, `client.beta.messages.toolRunner(...)` in the Anthropic TypeScript SDK resolves to the final message from Claude. The method starts the beta tool runner, which executes tools as Claude calls them. To read the answer, loop over `finalMessage.content` and take `block.text` where `block.type` is `"text"`. Below, `getWeatherTool` is a tool defined earlier with `betaZodTool()`.

```typescript
const finalMessage = await client.beta.messages.toolRunner({
  model: "claude-opus-5-6",
  max_tokens: 1024,
  tools: [getWeatherTool],
  messages: [{ role: "user", content: "What's the weather like in Paris?" }]
});

for (const block of finalMessage.content) {
  if (block.type === "text") {
    console.log(block.text);
  }
}
```